**Why focus doesn't move into the text after opening a tab in Claude Docs**

If Space or Return (Enter on Windows) opens one of a doc's tabs but focus remains among the rows, you're in the Claude Docs list of doc tabs that is displayed next to the text. Choosing a heading with either key does take you into the text at that heading. To reveal headings, press the Right arrow on the current doc tab; they're listed only when that tab has at least two. The same arrow exposes any row's subtabs, and the Left arrow collapses them.